Diego ships a desktop tool that bundles its own copy of the Windows sandbox binary. After he updates the library, users report that sessions will not start at all, even on machines where nobody ever opened up their user folder to the sandbox.

The error to look for is `srt_win_outdated`. In Anthropic Sandbox Runtime (srt), whose Windows support is in alpha, the binary `srt-win` writes a session's read denies on granted paths, and the library relies on it to do so. A session therefore refuses to start on an `srt-win` that does not report the capabilities the library needs. The refusal happens whether or not a profile read grant is recorded at that moment.

The library and `srt-win` can be different builds when a program embeds its own, which is Diego's case. His bundled build needs to be one that reports those capabilities.